No beta namespace appears in Anthropic's sample Go loop for running Claude's tool calls by hand. From one request to the next, the `Messages` history grows and is sent in full, while the `Tools` slice, the model `claude-opus-5-6` and the limit of 16000 tokens stay unchanged.

```go
client := anthropic.NewClient()

resp, err := client.Messages.New(context.Background(), anthropic.MessageNewParams{
    Model:     "claude-opus-5-6",
    MaxTokens: 16000,
    Messages:  messages,
    Tools:     tools,
})
```

The `anthropic` package comes from `github.com/anthropics/anthropic-sdk-go/v2`, and the method used on each pass is `client.Messages.New`.